An IT manager at a retail chain is setting up training access for a new analytics department. He has to form the team, bring people in, and decide on the employees queued up asking to join.

The DataCamp plugin for Claude lists tools whose names cover these membership tasks:

```
create_team
delete_team
add_team_member
get_group
create_invite_link
approve_waitlist_entry
deny_waitlist_entry
```

His setup lines up with `create_team` for the new department and `add_team_member` or `create_invite_link` for bringing staff in. The queue of requests corresponds to `approve_waitlist_entry` and `deny_waitlist_entry`. If a team is no longer wanted, the list includes `delete_team`, and `get_group` is there for groups. The plugin's listing says that managing groups and members is part of team admin, which unlocks only after he authenticates.